Tab `title` values in a `browser_state` block, the tab report for the Claude API's browser use tool (`browser_toolset_20260801`), are escaped by the API: it handles double quotes and backslashes when it renders them into text for Claude. Do not pre-escape a title, or it reaches Claude double-escaped. Truncating or dropping a suspicious title remains worthwhile. A download entry's `url`, `path`, and `error` also render into text Claude reads; the API quotes and escapes them as it does titles, and you should treat them as untrusted.